`/schedule` is the Claude Code command for creating scheduled jobs that run in the cloud. Because the job does not run on your machine, it keeps working even when your laptop is closed. That sets it apart from `/loop`, which schedules recurring tasks locally. Scheduled cloud jobs are off by default and may be disabled by your organization's policy; if the command returns "not available," your admin has likely not enabled it for your workspace.